Kofi runs infrastructure for a logistics firm. He wants his Claude Code plugin to check operations as they happen and enforce team rules, and he is unsure whether a fixed script or a model's judgment should make each call.

The hook-development skill in Anthropic's plugin-dev toolkit is meant for creating event-driven automation, validating operations or enforcing policies in a plugin. Hooks are the pieces that respond to events, and the skill covers two kinds. Prompt-based hooks, which it recommends, use LLM decision-making. Command hooks provide deterministic validation, which suits Kofi's rules that must give a fixed answer.

Beyond that choice, the skill covers hook output formats and JSON schemas, security best practices and input validation, and `${CLAUDE_PLUGIN_ROOT}` for portable paths, which Kofi can use when his hooks refer to files in the plugin.